**Weak Reporting Habits Compared with report-builder's Rules**

Anthropic's anthropics/knowledge-work-plugins GitHub repository contains the small-business plugin and its report-builder skill. The skill's output template has Claude deliver a chat summary and then an XLSX workbook every run, treating the summary as the product and the workbook as its appendix. Several of its rules are set against a specific bad habit.

*Vague findings versus specific ones.* "Sales were mixed" says nothing. A finding should name the record or group and the number. The template's sample "Monday operating pack" names the location, gives the figure, says how long the trend has lasted and proposes a next step.

*Long lists versus short ones.* The chat summary carries three findings at most, because "a summary with nine bullets is a table with extra steps."

*Unlabeled partial periods versus fair comparisons.* Month-to-date results measured against a whole prior month always resemble a collapse, and the template says this error has panicked owners over a number that was fine. Claude should compare like-for-like or add a label, for example by showing the prior month's same-day figure, and should never present a partial period against a full one without saying so.

*Raw cells versus formatted ones.* Currency and percentages get their proper formats instead of appearing as raw floats. Deltas, meaning changes against a comparison, sit in a separate column instead of the value cell. Negatives appear consistently in parentheses or red, the header row is bold and frozen, and each tab's footer row names the source and pull timestamp.

*Hand assembly versus a script.* A scripted workbook is quicker to build and reruns identically next month.